**Q: I'm new to Claude Managed Agents. What does giving an agent a "roster" actually get me?**

A roster is the list of agents your main agent can delegate to. In Managed Agents (beta) multiagent sessions on the `multiagent_20261001` type, it lives in `subagents.predefined_agents`. The agent hands well-scoped tasks to the entries on it, which are typically cheaper workers or specialists carrying their own system prompts and tools.

Each roster agent does its work in its own session thread, a context-isolated event stream with a separate conversation history. You can list those threads and stream them to see what each worker is doing. Having a roster doesn't rule out an advisor, which the agent consults mid-turn: it can have both. On Amazon Bedrock, only the older `coordinator` type is accepted and advisor models aren't available.